**Q: I want to pilot the self-hosted Agent Proxy on two runners. The rest of the environment runs an older Claude Code, but they won't touch the proxy, so I can leave them alone, can't I?**

No, update them first. Once a self-hosted environment has an Agent Proxy key, its sessions on an outdated Claude Code can fail, and that includes sessions on runners that don't use the proxy at all. The risk follows the environment that holds the key, so a two-runner pilot still exposes the others. Update all of the environment's runners, and only then issue the key. The self-hosted Agent Proxy, which you run in your network between sessions and the services they call, is in public beta.